**Q: My `~/.ssh/config` entry uses `RemoteCommand` to drop me into a container. I assumed a Claude Desktop SSH session would land there too, but it's running on the outer machine. Why?**

Claude Desktop doesn't enter a container that way. When the entry you connect with relies on `RemoteCommand` to get into a container, the session runs on the machine that `ssh` logs in to.

For a container that publishes no SSH port, connect with a `ProxyCommand`. This entry starts an SSH server in the Docker container for each connection; swap in your own container, user, and machine names:

```text
Host devbox-container
  User dev
  ProxyCommand ssh build.example.com docker exec -i devbox /usr/sbin/sshd -i
```

Remove `RemoteCommand` and `RequestTTY` from your entry for `build.example.com` as well.